**Allow "Automatically approve" mode** is an organization setting for Claude Team and Enterprise plans, located in **Organization settings > Capabilities**. It determines whether members can use "Automatically approve" mode (auto mode) in Claude Cowork. The setting is on by default, so members have the mode unless the organization switches it off. Once it's off, "Automatically approve" no longer shows up in members' mode selector.